**I assumed anything a legal tool drafts gets stamped as work product. Will the minutes from the corporate-legal plugin carry that header when I send them round to the directors?**

No. The board-minutes skill in Anthropic's corporate-legal plugin (GitHub repository anthropics/claude-for-legal) treats the minutes themselves as a corporate record, not a privileged document. For that reason it tells Claude not to apply the work-product header to the minutes as circulated. That header is the marking the plugin places at the top of material it regards as work product, and under this skill the circulated minutes do not belong in that category. The skill does use the header elsewhere, on the review material that accompanies the draft.